A landlord's attorney believes a former tenant sued too late and had already signed a paper giving up the claim. She wants to organize the evidence for those two arguments the same way she would for a claim.

The civil mode of the `/claim-chart` skill, in the litigation-legal plugin of Anthropic's claude-for-legal repository, supports mapping affirmative defenses. Its examples include statute of limitations, laches, estoppel, waiver, unclean hands, release, accord and satisfaction, failure to mitigate, comparative fault, contributory negligence and assumption of risk, and the list is open-ended. Her two arguments correspond to statute of limitations and release. Defenses can be charted because they have their own elements. The defendant must prove those elements or, for some defenses, the plaintiff must negate them once they are raised. She would run `/claim-chart --civil` and give the defense and her side.